**I'm new to this. I assumed the Adobe Workfront plugin for Claude could only nudge everybody on an approval at once, with no way to target the people who haven't answered. True?**

Not quite. The Adobe Workfront plugin for Claude includes two approval reminder tools, and their names point to different recipients. One is `approvals_send_reminder_to_participants`, which is named for reminding an approval's participants. The other is `approvals_send_reminder_to_undecided`, which is named for reminding those who are undecided. If the goal is to reach people who have not yet made a decision, the second is the tool whose name matches that need. Both appear in the tool list on the plugin's Claude marketplace page, in the group with the `approvals_` prefix.